**Asking for calmer updates and getting a lower version number**

Lucien teaches a coding course and wants fewer surprises during live demos. He moves his native Claude Code installation to the slower update track, then notices that `claude --version` prints a smaller number than before.

The track is called the release channel, and there are two ways to set it. Inside Claude Code, he can open `/config` and change **Auto-update channel**. Alternatively, he can edit settings.json:

```json
{
  "autoUpdatesChannel": "stable"
}
```

The smaller number is a known effect of choosing stable. That channel typically serves a version about a week old, so a native installation can step down to a build older than the one it was running. To prevent this, Lucien should also have pinned the `minimumVersion` setting to his current version, since updates refuse to install anything below that minimum.